**`/model claude-opus-5-5`, `/effort` and `/autocompact` after Claude Code 2.1.354**

`/model claude-opus-5-5` returns Claude Code to Opus 5.5. It became relevant with version 2.1.354 (December 21, 2026), which moved Opus 5.5 and Sonnet 5.5 picks saved to an account to 5.6; on Enterprise, the move happened once an admin allowed it. Model IDs written in settings stayed as they were.

```
/model claude-opus-5-5
```

`/effort` and `/autocompact` were the commands for setting values again, because effort started at medium on Opus 5.6 and Sonnet 5.6, and a level or auto-compact window saved for the 5.5 models did not carry over.